**Our internal wiki has one row per cloud vendor for Claude progress update support. Is that enough detail?**

One row per vendor hides real differences, because the model list for the progress updates beta depends on which variant of the cloud you use. Progress updates are the short notes that Claude writes between tool calls.

Split Bedrock in two: Amazon Bedrock lists five models, while Amazon Bedrock (bedrock-runtime) lists nine. Do the same for Microsoft Foundry, which has three models when hosted on Azure and nine when hosted on Anthropic. Claude Opus 5.6 shows the effect. It's listed on bedrock-runtime and on Foundry hosted on Anthropic, and missing from Amazon Bedrock and from Foundry hosted on Azure. Claude Models on Google Cloud lists the same nine models whether Anthropic or Google manages it.